**`user_profile_id`**

`user_profile_id` is an optional Create Workspace parameter in the Claude API (`POST /v1/organizations/workspaces`) that attaches a user profile, by ID, to the Workspace. From then on, every inference request through the Workspace must name that profile, and the API rejects a request naming none or a different one. The attachment is permanent: the profile can't be replaced or removed later. The profile also can't be deleted until every Workspace that has it is archived. The ID below is a placeholder.

```json
{
  "name": "Workspace Name",
  "user_profile_id": "<user profile ID>"
}
```